An engineering director knows that one of her developers works in Claude Code from a terminal all day, yet the **Desktop usage** page shows almost no sessions or tokens for him. She assumes reporting is failing on his machine.

The page, part of the Enterprise Admin Console for Claude Desktop third-party (Desktop 3P) deployments, doesn't include Claude Code outside Claude Desktop in its session and token counts. For terminals, IDEs, and scripts, it shows something different: records of when Claude Code downloaded the organization's settings. Those appear in the **Claude Code in terminals and IDEs** column of the **Team** table and in the CSV file from **Export**. Anyone who can open the page sees them, so the director should look there for his terminal setup.